**The fallback model's response paused on my message thread. Is sending only the token enough, since the thread should have everything?**

The thread is missing that response. When a Claude API request uses server-side fallback and enables Resumable Messages (beta, header `resumption-2026-10-08`), a message thread doesn't store a response that came from the fallback model. Your application needs to hold on to that content itself.

To continue, resume with the paused response's token and the full conversation. As with any paused turn under server-side fallback, keep `model` and `fallbacks` the same, and the fallback model that paused will continue. The resuming request doesn't fall back, so plan for how to handle a refusal at that point.